After the authorization server has been exposed at `https://auth.<tunnel-domain>` through a Claude Platform MCP tunnel (research preview), your MCP server still has to refer to that tunnel issuer. It does so by returning `"authorization_servers": ["https://auth.<tunnel-domain>"]` and by describing itself with `"resource": "https://mcp.<tunnel-domain>"`. Both fields belong in the MCP server's response at `/.well-known/oauth-protected-resource`.